An inventory system has slowed down, and the developer who inherited it wants a reusable checklist for finding the causes. Anthropic's CLAUDE.md guide for Claude Code (November 25, 2025) shows an example custom slash command, a prompt saved as `performance-optimization.md` in `.claude/commands/` and run as `/performance-optimization`. Its first two review areas read:

```
### Database & Data Access
- N+1 query problems and missing eager loading
- Lack of database indexes on frequently queried columns
- Inefficient joins or subqueries
- Missing pagination on large result sets
- Absence of query result caching
- Connection pooling issues

### Algorithm Efficiency
- Time complexity issues (O(n²) or worse when better exists)
- Nested loops that could be optimized
- Redundant calculations or repeated work
- Inefficient data structure choices
- Missing memoization or dynamic programming opportunities
```

The prompt tells Claude to analyze the provided code for bottlenecks and optimization opportunities in these areas, among others.